**Q: We call the platform with an organization-scoped credential. Which workspace will Dream activities be attributed to in the compliance feed?**

They are attributed to the organization's default workspace. A Dream is an asynchronous memory-consolidation job, and the Claude Compliance API feed (`GET /v1/compliance/activities`) logs it through `platform_dream_created`, `platform_dream_cancelled` and `platform_dream_archived`.

Each of these activities has a `dream_id`, a tagged ID such as "drm_01HX...", and an optional `workspace_id`, such as "wrkspc_01HX...", naming the workspace the dream belongs to. For organization-scoped credentials, that `workspace_id` is the default workspace of the organization. The field is optional and nullable, so code that groups Dreams by workspace should handle a missing or null value.